`CLAUDE_CODE_EVEN_MORE_DANGEROUSLY_SKIP_PERMISSIONS`, which lets critical-path `rm` and `rmdir` commands run with no prompt in `bypassPermissions` mode on Claude Code v2.1.311 or later, has no effect on a `claude` running inside another session. That covers one started from a session's Bash tool or from a hook, even with the variable on its command line. Start `claude` from your own shell instead. Don't rely on this nested-session limit as a security boundary, and set the variable only in an isolated environment whose contents you can afford to lose.